**Resent history is free, isn't it?** *Claude read my question and tool definition in round one, so I figured round two of a Messages API tool loop wouldn't count them again.*

They count again. The second request is billed for four things: the tool, the question, the tool call and the tool result. Input therefore grows from one request to the next, and the `usage` object in each response lets you see it. Anthropic's `get_weather` example on `claude-opus-5-6` reports this for the first response:

```json
"usage": { "input_tokens": 610, "output_tokens": 74 }
```

The second response reports this:

```json
"usage": { "input_tokens": 720, "output_tokens": 41 }
```

Input rose from 610 to 720 tokens, while output went from 74 for the response with the tool call to 41 for the final answer.